`toolSearchEnabled`, a managed configuration setting of Claude Desktop, had the effect of its `false` value widened in v19.28495.1 (2026-12-15). From that release, `false` also left out the beta value `per-turn-control-2026-07-01`. The release entry covered 19.28495.0 as well, which some computers got first.